A new industrial engineer is trying to work out how much of the scheduled time a press actually spent running, and she is unsure what to divide by. The OEE reference in the Claude for Manufacturing daily-production-report skill gives the formula for availability, one of the three OEE components:

```
Availability = run time / planned production time
```

The denominator is not something Claude derives from the data. The reference calls planned production time a configured definition, set per site: scheduled shift hours minus whatever that plant excludes, such as planned maintenance windows, breaks or scheduled changeovers. Her press's figure therefore depends on the exclusions her own site has chosen, which the plugin's `onboarding` skill records.